A QA lead has a dashboard that should list every action his test-automation agent's callbacks blocked. He fills it by watching the agent's message stream for the callbacks' user-facing notes, and some blocks never show up.

Those notes are the `systemMessage` field that a Claude Agent SDK hook returns for the user. On Claude Code v2.1.227 or later, a hook's `systemMessage` can surface in the message stream as an `SDKInformationalMessage`, but whether it does depends on the event. The stream is therefore not a dependable record.

To surface hook decisions to an application reliably, log them separately or use a dedicated output channel. In Python, his `PreToolUse` hook can record the decision itself:

```python
async def block_edit(input_data, tool_use_id, context):
    record_decision(tool_use_id, "deny")  # his own logging function
    return {
        "hookSpecificOutput": {
            "hookEventName": input_data["hook_event_name"],
            "permissionDecision": "deny",
            "permissionDecisionReason": "Test fixtures are read-only",
        }
    }
```